An existing version constraint limits what `composer update` will install, which matters to PHP developers who want Claude API version `2026-10-21`. That command by itself does not go beyond the current constraint. The SDK release they need is 1.0.0, since no earlier PHP version uses `2026-10-21`, and they get it by requiring the `anthropic-ai/sdk` package with Composer:

```bash
composer require "anthropic-ai/sdk"
```